A developer building hands-off workflows worries about two things: inputs too long for a model to take in, and a model that drifts from what it was told to do. He asks how another company weighed these. In Anthropic's case study, the founders of Circleback, a meeting intelligence platform that integrated Claude Haiku 3.5 and Claude Sonnet 4, noted that Claude offered large context windows (the amount of text a model can take in at once) and superior instruction following. According to the Circleback team, the instruction following gave them the precision they needed for automated workflows. They also found that Claude's context windows and consistent performance made it ideal for their core product functionality.